**Q: Adding an example and a cargo feature to anthropic-sdk-rust. Checklist?**

For the example, the CLAUDE.md of the Anthropic SDK for Rust wants examples few and short, about one for each helper (a helper is hand-written code, such as methods added to a generated type). The example opens with one `//!` sentence and the command that runs it. It also needs an entry in `Cargo.toml`.

For the feature, there is a documentation step: a new cargo feature gets a row in `src/lib.md`.